Refusals and audio stored in an OpenAI chat history have no effect when that history is sent to Claude. Anthropic's OpenAI SDK compatibility layer disregards the `refusal` and `audio` fields, along with `refusal` content parts. Text gets through, either as a string or as `text` parts, and so do calls recorded in `tool_calls` or `function_call`. This support pattern describes the `assistant` role.